`upstream.allowed_ips` is a setting of the proxy component in an MCP tunnel stack on Claude Platform (research preview). It serves as the proxy's primary defense against SSRF, or server-side request forgery. Operators should restrict it to the smallest CIDR ranges that still cover the MCP servers behind the tunnel.